The `limits` array forms the body of `POST /v1/organizations/workspaces/{workspace_id}/rate_limits/{rate_limit_id}`, which sets workspace rate limits in Claude's Rate Limits API (Admin API). It holds one or more `{type, value}` entries, and every entry must be for a different limiter type. Any limiter type missing from the array stays at its current value. This body touches two types and leaves the others alone:

```json
{
  "limits": [
    { "type": "requests_per_minute", "value": 2000 },
    { "type": "input_tokens_per_minute", "value": null }
  ]
}
```